Hikers check a trail-conditions app with gloves on and little patience. After each status lookup, the developer wants to tell Claude to keep the answer to one sentence.

The Python tool runner (beta) in the Claude SDK lets the loop inject that follow-up. `get_trail_status` below is the app's tool, defined with `@beta_tool`.

```python
runner = client.beta.messages.tool_runner(
    model="claude-opus-5-6",
    max_tokens=1024,
    max_iterations=10,
    tools=[get_trail_status],
    messages=[{"role": "user", "content": "Is the ridge trail open?"}],
)

for message in runner:
    if message.stop_reason != "tool_use":
        continue
    tool_response = runner.generate_tool_call_response()
    if tool_response is not None:
        runner.append_messages(
            message,
            tool_response,
            {"role": "user", "content": "Answer in one sentence."},
        )
```

Because `append_messages()` switches off the automatic append for that iteration, `message` and `tool_response` go in ahead of the follow-up. The `tool_use` check matters because `generate_tool_call_response()` runs the calls. Turns without a tool call leave state untouched so the loop exits, and `max_iterations` bounds it.